# On-call handoff: four transparency log alerts and their severity

These notes are for an engineer taking over a custom monitor of the Access Transparency transparency log, a beta feature of the Compliance API. The monitor reads `anthropic_access` and `cmek_preserve` events from the Activity Feed. It checks each event's `transparency_log_leaf_index`, the event's position in the log, against signed checkpoints that commit to the log's entries.

**An event arrived late, with its index.** This matches designed behavior. Once the log exists and the organization is enrolled, events are appended before the feed serves them. If a fault keeps the feed from getting the index, the feed delays the event and does not serve it bare. The event is already in the log and appears, index included, after remediation.

**An event has no index.** Compare its date with two things. If the organization was not enrolled then (before enrollment, or in a gap between un-enrollment and re-enrollment), the absence is normal. It is also normal if the event predates the log's creation, which covers the earlier history of organizations that enrolled before the log was introduced. Outside those two cases, an index-less event is not expected.

**An index is present but its inclusion proof is unavailable.** Do not mark the event as committed, because the index is only a pointer until inclusion is verified. A `404` for an index read from a served event is transient, so retry after a short delay. Escalate if the proof still cannot be fetched long after a covering checkpoint should have been published.

**The log cannot prove consistency with a stored checkpoint.** If the log once signed that checkpoint for you and can no longer show that it extends it, this is a verification failure. Do not close it as a usage error.